An IT helpdesk bot always makes exactly three calls to the Claude API per ticket, a number its developer picked by guessing. Password questions waste calls, and printer problems that need several diagnostic checks get cut short.

The standard agentic loop for client-executed tools replaces the fixed count with a condition. It opens with a request holding the `tools` array and the user message. After that, the `stop_reason` of each response decides whether to continue, as this pseudocode shows:

```text
send request (tools array + user message)
while stop_reason == "tool_use":
    run each requested tool
    format the outputs as tool_result blocks
    send a new request that continues the conversation
```

Every other value ends the loop, including `"end_turn"`, `"max_tokens"`, `"stop_sequence"` and `"refusal"`. Claude has then either given its final answer or stopped for a reason the helpdesk code should handle.